Even the weakest result of one Claude Opus 5.5 policy, 96.4% solved, topped the best result of running everything once at `high` effort, 95.8%. It was also cheaper, at about $0.17 USD against $0.29 USD. The policy is escalation from `low` to `high`: a first pass at `low` effort, with `high` reserved for the tasks that failed. Across run pairings on Anthropic's SWE-bench Pro coding subset it reached as much as 97.5%, while the single `high` pass went as low as 94.8%. Anthropic derived these figures task by task from its Opus 5.5 runs.